At a staff retreat, the manager of a worker cooperative notices that every AI conversation starts with which tasks a machine could take over. He is looking for a different opening question to put to the group.

The National Domestic Workers Alliance (NDWA) coined a phrase for its alternative: "dignity-driven AI." Alistair Stephenson, NDWA's Chief Strategy and Impact Officer, told Anthropic that the approach starts not with "What can this technology automate?" but with "Whose life and work can this improve, and who gets to decide?" He defined dignity-driven AI as using technology to strengthen workers, support human connection, expand worker voice, and improve the quality of work. Stephenson called Ask Aya, the support tool that NDWA built on Claude for nannies, cleaners, and home care workers, the organization's answer.